When storms ground flights, a regional airline's rebooking assistant sees a flood of requests. Some services run on Claude Opus 5.5 with custom limits on the Claude API, and one runs on Claude Opus 4.8 under a capacity commitment. The team wants everything on Claude Opus 5.6 before winter.

Three facts shape the plan. On the Claude API, Claude Opus 5.6 shares its rate limits with Claude Opus 5.5, including custom limits, so traffic on both models counts against the same limits. It has its own ramp limit, however, so heavy traffic should move gradually. The team shifts one service at a time during calm weather.

The commitment is the third issue. Claude Opus 5.6 doesn't support Priority Tier, so an organization that has a commitment must plan capacity for the new model separately.